**Claude Tag API writes replace earlier manual edits**

A Claude Tag API write takes effect over whatever a person previously entered for the same setting in claude.ai or Slack. Claude Tag is Claude working in Slack channels, and its API is in beta for Claude Enterprise organizations. The rule is symmetric: once a person changes that setting again, the manual value displaces the one from the API. Order in time is what counts, in both directions.